Claude Haiku 5.5 and Claude Opus 5 think adaptively by default in the Claude Messages API: with no `thinking` field, the model determines whether and how much to think. Both reject `thinking.type` `"enabled"` (extended thinking) with a 400 error. Both accept `"disabled"` to turn thinking off, but only at `low`, `medium` or `high` effort. At `xhigh` or `max`, this setting returns a 400 error:

```json
{"thinking": {"type": "disabled"}}
```